**Seeing where a Claude model loses points**

Scores of 50% on reports lacking a risk section, 90% on typical ones, and 100% on those spanning multiple projects were what Claude Haiku 4.5 earned in an August 2026 field-extraction demo. Newer models will score differently. That detail was visible because the 50 test reports had been sorted by kind (10 without a risk section, 10 multi-project, 30 typical) and each model's result was reported per kind as well as overall. The demo is Claude Academy's Meridian eval, built around a fictional engineering consultancy.